`response_obj["violations"]` is the list that Anthropic's Python batch content moderation example loops over to report what Claude flagged. `response_obj` is the parsed JSON returned by `batch_moderate_messages`. For each detected violation the loop prints the original comment, the violated categories joined with `", "`, and the explanation.

```python
response_obj = batch_moderate_messages(user_comments, unsafe_categories)

for violation in response_obj["violations"]:
    print(f"""Comment: {user_comments[violation["id"]]}
Violated Categories: {", ".join(violation["categories"])}
Explanation: {violation["explanation"]}
""")
```